**Anthropic's HackerOne program**

Anthropic's HackerOne program is the channel for reporting a security vulnerability discovered in Claude Code. Submissions go to https://hackerone.com/4f1f16ba-10d3-4d09-9ecc-c721aad90f24/embedded_submissions/new. A report should include detailed reproduction steps. The person who found the vulnerability should not disclose it publicly, and should allow Anthropic time to address the issue before any public disclosure takes place.